The `./scripts/link` script in anthropics/anthropic-cli accepts two kinds of target when linking the `ant` CLI to a version of the Anthropic Go SDK. The first is a specific version from a repository, where the version can be a branch, a git tag or a commit hash:

```sh
$ ./scripts/link github.com/org/repo@version
```

The second is a path to a local copy of the SDK:

```sh
$ ./scripts/link ../path/to/anthropic-go
```